**Organization settings that SSH depends on in Claude Science**

**Members' computers** must be on for Claude Science code to run over SSH in a Team or Enterprise organization, although plain shell commands over SSH work without it. SSH also requires Claude Code's **Desktop** setting to stay on. **Computer access**, in **Organization settings > Capabilities**, lets members use **Add compute** for chats and reach their SSH machines from the web or a phone, so leave it on too. Organizations that want only some hosts can restrict which ones members connect to.